Event listeners in a Zoom Video SDK Web app are registered at the very start, when the SDK client/context is initialized and before any join. The session token is generated or fetched from the backend next. After that the app joins the session and establishes its media streams, and while the session is active it handles participant, media and control events. This four-stage order is the one that the Zoom plugin for Claude gives in its "Video SDK Web 5-Minute Preflight Runbook".